**Q: I believe the Website Visits part of Claude's Common Room contact profile uses the same 60-day window as activity. Correct? And is the Spark part always there?**

Neither is correct. The contact-research skill in the partner-built Common Room plugin sets Website Visits to the last 12 weeks, while Recent Activity uses the last 60 days. Website Visits gives a total visit count plus a list of the pages visited, and it appears only if visit data exists. The Spark Profile section is also conditional: Claude includes it only when the Spark data is non-null. Spark is Common Room's research on a contact, and the section reports the persona type, a background summary and influence signals.